`file_id` references from the Claude Files API depend on the file type: a Messages request can use one on every model that supports that type of file. For images this covers all current Claude models. PDFs, and other file types handled with the code execution tool, have model support documented with those features, so check there before pairing such a file with a model.